`This runner couldn't read` is a session-start failure in Claude Code self-hosted environments, which are in public beta on Team and Enterprise plans. The runner requested a repository with its git credentials, and the git host answered that it wasn't found. Either the repository doesn't exist, or those credentials can't reach it. An administrator fixes it by giving the runner's git credentials read access and then starting a new session. A user who named a nonexistent repository starts a new session with the right one.